An IT administrator at an architecture firm keeps a spreadsheet of the video conferencing units in the firm's meeting rooms and wants a script to list, add, edit and remove their Zoom entries. The REST API reference in the partner-built Zoom plugin for Claude (`skills/rest-api/references/meetings.md` in `anthropics/knowledge-work-plugins`) covers this with four H.323/SIP device operations in the Zoom Meetings API, all under the base URL `https://api.zoom.us/v2`:

```
GET    /h323/devices             deviceList
POST   /h323/devices             deviceCreate
PATCH  /h323/devices/{deviceId}  deviceUpdate
DELETE /h323/devices/{deviceId}  deviceDelete
```

The right-hand name is each operation's ID. Listing and creating act on the collection, while updating and deleting need a `deviceId`. Updates use `PATCH`. Scope names are defined per operation, so the administrator should check each operation's Zoom API Hub page for exact scopes before writing the script.